**Recognizing a Video SDK RTMS webhook**

When a Zoom RTMS webhook identifies its stream by `session_id` instead of `meeting_uuid`, it belongs to a Video SDK session. Such a stream begins with a `session.rtms_started` event and finishes with `session.rtms_stopped`, and receiving either one calls for a Video SDK App rather than a General App. That combination defines the Zoom Video SDK entry in the RTMS webhooks reference of the Zoom plugin, kept in the anthropics/knowledge-work-plugins repository.